Matching a domain with `like` brings back unrelated companies, according to the prospect skill in the Common Room plugin. For that reason, when a domain on a seller's list is new to Common Room, the skill's List Mode tells Claude to use an exact match, filtering `groupWebsite` with `eq` and the domain. The lookup asks for seven fields: `description`, `employees`, `revenueRange`, `subIndustry`, `technologies`, `location` and `primaryWebsite`. The object being queried is `ProspectorCompany`, which holds companies not yet in Common Room.